**The life of a file in the Claude Files API**

A file in the Files API passes through three stages: it is uploaded, it is referenced from messages, and it goes away by deletion or expiry. In the Python SDK (0.124.0 or later) uploading and deleting go through `client.files`, which needs no beta header. Amazon Bedrock and Google Vertex AI do not offer the feature.

Uploading happens once. `client.files.upload(...)` returns an object whose `id` stands in for the file from then on.

Referencing can happen many times. Someone with several questions about one document sends a separate `client.messages.create(...)` call for each, pairing a text block that carries the question with a block that names the same `file_id`. The document is not uploaded again for any of these requests, although its content is billed as input tokens when a message uses it. The reference always has the source `{"type": "file", "file_id": ...}`. What varies is the type of the enclosing content block:

```python
# PDFs and text documents
{"type": "document", "source": {"type": "file", "file_id": uploaded.id}}

# Images
{"type": "image", "source": {"type": "file", "file_id": image_file.id}}
```

Here `uploaded` and `image_file` are objects returned by earlier upload calls.

Deletion ends the cycle. After the last question, `client.files.delete(uploaded.id)` removes the file by its ID. Without that call, a file persists unless it was uploaded with an expiry.

One step is missing from this cycle: getting an upload back. `client.files.download(file_id)` exists, but it serves only files created by the code execution tool or skills, never those a user uploaded.